Usage records for a grant-history research tool at a museum show fourteen web lookups for a single question, although the developer set a ceiling of five. The tool continues long jobs with resumption tokens.

This is expected behavior for Claude's web search tool when it is combined with Resumable Messages, a beta feature. Ordinarily `max_uses` limits the searches in a whole turn, even one that spans several Messages API requests. Once a turn is resumed with a resumption token, the limit applies to each request separately, and the turn's total can exceed `max_uses`.

```json
{"type": "web_search_20250305", "name": "web_search", "max_uses": 5}
```

With this definition, each request in the token-resumed turn has an allowance of five searches. The museum's developer should therefore read the number as a per-request cap and plan for the total across all resumed requests.